**The try/catch around an action handler (email-agent demo)**

The `handler` is the async function that executes a one-click action in the email-agent demo, found in the anthropics/claude-agent-sdk-demos repository. Its Actions Specification (v2) wraps the handler call in a TypeScript try/catch block. An error thrown by the handler is caught and turned into a failed result, with `success: false` and a message that starts with "Action failed:" followed by the error's own message:

```typescript
try {
  result = await handler(params, context);
} catch (error) {
  return {
    success: false,
    message: `Action failed: ${error.message}`
  };
}
```